An engineering manager, Aisha, must decide which security problems her team tackles this sprint. A bare list of warnings would not help her; she needs to know how serious each one is, what it could cause, and how a developer can see it happen.

The Scan Codebase option of the Claude Security plugin for Claude Code, in beta, returns five things with every finding: a severity, a CWE category (a classification of the type of weakness), potential impact, reproduction steps, and a suggested path to remediation.

Aisha can rank findings by severity and potential impact, group them by CWE category, and hand a developer the reproduction steps along with the suggested fix. She gets them by running `/claude-security` and choosing Scan Codebase.